**zoom_commerce:write:admin**

`zoom_commerce:write:admin` is the Zoom classic OAuth scope for "Zoom Commerce API write access for account admin", as listed under ZoomCommerce in the Zoom plugin of Anthropic's `knowledge-work-plugins` repository. Its APIs create end customer accounts and add contacts, create and update deal registrations, and create, update and submit subscription quotes for provisioning. They also create subscription orders, preview delta metrics and subscriptions in an order or quote, and upload a PDF attachment to a deal registration or quote.